Whether a browser session holds credentials decides if one optional action of Claude's browser use tool is appropriate. In a session that has them, leave that action in its default disabled state; only credential-free sessions should allow it. The reason is that it operates with the page's full privileges. The action in question is `javascript_exec`, a member of the Claude API's `browser_toolset_20260801`.